Suppose an agent's model calls have to pass through a company's own model gateway, or reach Microsoft Foundry, Amazon Bedrock, or Claude Models on Google Cloud (Google managed). Within Claude Managed Agents, that requirement points to hosting the service yourself. A requirement to keep agents, sessions and session history in storage that you operate leads to the same place. The option covering both cases is self-hosted Managed Agents.